**Q: Can Claude audit my repo for Opus 5.6 incompatibilities without touching any files?**

A: Yes. The `/claude-api` command takes plain-language requests, so you can ask for a report only:

```text
/claude-api list what breaks moving to claude-opus-5-6. Don't edit code.
```

Once you've read the list and want Claude to make the move to Claude Opus 5.6, ask for the migration itself:

```text
/claude-api migrate this project to claude-opus-5-6
```

Prompts can be handled as a separate request, limited to changes you approve:

```text
/claude-api update this project's prompts for claude-opus-5-6. Only fix behavior that I confirm.
```

The command also covers starting from nothing, with `/claude-api build a small app that uses claude-opus-5-6`.